**The wait tool counts as one of the request's tools**

The wait tool (type `wait_20261101`, name `wait`) lets Claude wait for the result of an async tool call in the Claude API, on models that support async tools. After you put it in `tools`, Claude can call `wait` in any response, including one where no call is running, and your application has to answer. It is counted among the request's tools. Where forced tool use is allowed, a `tool_choice` of `any` can pick the wait tool, and a `tool_choice` of `tool` can name it.